A raw Claude API request written in Python might start with three headers: `x-api-key`, `anthropic-version` set to `2026-10-21`, and `content-type` set to `application/json`. Tying that request to your current OpenTelemetry span takes one more, `traceparent`. While the span is active, pass the dict to the `inject` method of `TraceContextTextMapPropagator`, found in `opentelemetry.trace.propagation.tracecontext`.

```python
import os

from opentelemetry import trace
from opentelemetry.trace.propagation.tracecontext import TraceContextTextMapPropagator

headers = {
    "x-api-key": os.environ["ANTHROPIC_API_KEY"],
    "anthropic-version": "2026-10-21",
    "content-type": "application/json",
}

tracer = trace.get_tracer("my-service")
with tracer.start_as_current_span("summarize_issues"):
    TraceContextTextMapPropagator().inject(headers)  # adds traceparent
```